**I put `http://localhost` as the redirect URI in Entra for Claude Desktop's gateway SSO. Same thing as 127.0.0.1, isn't it?**

Not for this registration. Claude Desktop's LLM gateway single sign-on with Microsoft Entra ID needs this value exactly:

```text
http://127.0.0.1/callback
```

Use `127.0.0.1` rather than `localhost`, and keep the `/callback` path. Where you add it matters too. Open the application's **Authentication** blade, select **Add a platform**, choose **Mobile and desktop applications**, and enter the URI under **Custom redirect URIs**.

The URI has no port because Claude Desktop picks a free port at sign-in. Entra accepts any local port only on the **Mobile and desktop applications** platform, so the URI has to live there.